A small investment research shop asks an agent to build valuation spreadsheets. The first draft usually misses a sheet or two, so the developer wrote a loop that inspects the file, writes "try again" messages and resends them until the result looks finished.

Claude Managed Agents, which is in beta, covers this pattern with outcomes. An outcome tells a session, the stateful run of an agent, what the end result should look like and how to measure its quality. The agent then works toward that target, self-evaluating and iterating until the outcome is met.

The developer states the target in a `user.define_outcome` event. The `description` names the deliverable and the `rubric` says how quality is measured:

```json
{
  "type": "user.define_outcome",
  "description": "Build a DCF model for Costco in .xlsx",
  "rubric": { "type": "file", "file_id": "file_01..." },
  "max_iterations": 5
}
```

The `max_iterations` value caps the number of revision loops.